**Turning the orchestration demo into real work**

The Claude Cookbook's async multi-agent orchestration recipe (June 2026, Python SDK and asyncio) contains no domain task, only messaging and subagent mechanics. Adapting it to an actual job takes two steps per tool: write the tool definition, and write a handler that runs when an agent calls it. The demo's handler shows the shape:

```python
async def dispatch_sleep(block) -> str:
    s = int(block.input["seconds"])
    await asyncio.sleep(s)
    return f"slept {s}s"
```

The definition is then added to the `tools` argument of the recipe's `run_agent` function, and the handler to `extra_dispatch`.